**Total beginner question, sorry! I pictured an Agent Skill as a block of text that gets handed to Claude. Is there an actual machine involved where it can do things?**

There is. Agent Skills run in a code execution environment that provides three capabilities: filesystem access, bash commands, and code execution. Your Skill lives there as a directory, and Claude navigates it like any filesystem, reading `SKILL.md` (the main instruction file) and other files when it needs them and running bundled scripts through bash.

For you as the author, this means file paths matter. Write them with forward slashes, as in `reference/guide.md`, not with backslashes. The environment's limits also depend on the platform: claude.ai can install packages, while the Claude API has no network access and no runtime package installation.